Playwright, the browser automation library, is already installed for Python and Node.js in Claude Managed Agents (beta) cloud sandboxes, and those packages are the ones to use. Installing a different Playwright version causes a mismatch: it would look for a browser build that the sandbox does not have. Playwright's browser here is Chromium. Firefox and WebKit are not installed.